**What happens between the prompt and the finished deck**

Three things occur in order after `claude-opus-5-6` receives a Messages API request for slides with the PowerPoint Agent Skill available. Claude judges the Skill relevant to the task. It loads the Skill's complete instructions, having known only the name and description until then. Finally it runs the Skill's code, which produces the presentation. The full instructions therefore arrive only after relevance is established. That loading step is called the second level of progressive disclosure, and the earlier discovery through metadata is the first level.